**Choosing an SDK version for Managed Agents on Bedrock**

A team that works on Amazon Bedrock and wants to use Claude Managed Agents there from TypeScript has to know when the SDK started covering that combination. The date was 2026-12-01, the same day the `storage_not_ready` error code entered the library. Both additions belong to version 1.16.0 of the Anthropic TypeScript SDK.